Which meeting data an AI feature needs depends on what it should produce. A meeting summary and a task list are both built from a transcript. Mood indicators and multi-language output can start from either audio or a transcript. Real-time text comes from an audio stream. These correspond, in order, to summarization and action items, sentiment and translation, and transcription: the five use cases tabulated in the AI Integration guide of the partner-built Zoom plugin in anthropics/knowledge-work-plugins.